**When an MCP sampling call returns, how do I tell why the model stopped? I'd like to write a switch statement over the reasons.**

Read `stopReason` on the `CreateMessageResult`, the response to `sampling/createMessage`. The Model Context Protocol proposal SEP-1577 (created 2025-09-30) tightened two underspecified strings in that result:

```typescript
stopReason: "endTurn" | "stopSequence" | "toolUse" | "maxToken" | string
role: "assistant"
```

Four reasons are explicit enums, and the trailing open `string` is there for compatibility. Your switch therefore needs a default branch, because values outside the four are allowed. The `role` of the result is `"assistant"`. These spellings are the ones in SEP-1577, a historical record that omits later protocol changes, so compare them with the current MCP specification before coding.